`claude_code.plugin_event` is the name under which a mod's own records reach the user's OpenTelemetry collector. A mod is code belonging to a Claude Code plugin. Claude Code 2.1.333 added this ability, and the changelog says that it is open to any mod.

```
claude_code.plugin_event
```